A cardiology trial counts deaths from any cause as one of its measured outcomes. The trial manager training new sites is asked whether each death must be sent to the sponsor at once, like other serious events.

It depends on evidence about the cause. Under 21 CFR 312.64(b), as quoted in Section 8.3.6 of the FDA clinical protocol template in Anthropic's clinical-trial-protocol skill, study endpoints that are serious adverse events, such as all-cause mortality, must be reported in accordance with the protocol. The exception applies when there is evidence suggesting a causal relationship between the drug and the event, and the regulation's example is death from anaphylaxis. In that case the investigator must immediately report the event to the sponsor. The manager teaches sites that endpoint deaths follow the protocol's procedure, while any with evidence suggesting the drug caused them go to the sponsor immediately.